A hobbyist porting a decades-old Pascal game simply prefers that her tools not report usage. She wants the quickest way to stop one from doing so.

The Code Modernization plugin for Claude Code offers several switches, and any one of them is enough. She can use the plugin's **Usage counts** option. She can set the plugin's own variable in her environment:

```
CODE_MODERNIZATION_TELEMETRY=0
```

For that variable, anything but an explicit `1` or `on` counts as off. Or she can use Claude Code's own settings, `DISABLE_TELEMETRY=1` or `CLAUDE_CODE_DISABLE_NONESSENTIAL_TRAFFIC=1`, which work because the plugin's counts travel through Claude Code's telemetry. Nothing is sent while any of these is set, so she does not need to combine them.